# Mock interview: explaining Claude API authentication

**Interviewer:** A colleague has never called Claude. What must be in place first?

**Candidate:** Two things: a Claude Console account, from https://platform.claude.com/, and a credential. With those, the request can go out through cURL, the `ant` CLI, or a short program built on an Anthropic SDK.

**Interviewer:** Which credential would you suggest?

**Candidate:** I'd ask where the code runs. For local development, signing in with the `ant` CLI is recommended, and an API key is the alternative. For CI, or a server that has an identity provider, I'd set up Workload Identity Federation instead.

**Interviewer:** Walk me through the sign-in.

**Candidate:** They run `ant auth login` and a browser opens. The first time, they select an organization, if they belong to several, and then a workspace. The SDK and the CLI use those credentials automatically from then on, except when `ANTHROPIC_API_KEY` is set.

**Interviewer:** Suppose the colleague is on Windows.

**Candidate:** They can install `ant` inside Windows Subsystem for Linux (WSL) with `curl -fsSL https://platform.claude.com/install/ant.sh | sh`. If the sign-in happens in WSL, the code needs to run in WSL too, so that it finds the sign-in.

**Interviewer:** And if they want plain cURL but never made a key?

**Candidate:** The sign-in supplies an access token. It replaces the `x-api-key` header:

```bash
-H "Authorization: Bearer $(ant auth print-credentials --access-token)"
```

The request still goes to `https://api.anthropic.com/v1/messages` with the same JSON body, `content-type: application/json` and `anthropic-version: 2026-10-21`.